Payroll software at a staffing agency sends timesheet comments to Claude for categorizing, and the monthly report must start only after that bulk job completes. At present an employee launches the report by hand after guessing.

A polling loop against the Message Batches API removes the guess. In Python, the script imports `time`, builds a client, and calls `client.messages.batches.retrieve` repeatedly with the batch's `id`. When `processing_status` equals `"ended"`, all requests have finished and the loop breaks; otherwise it sleeps before asking again.

```python
import time
import anthropic

client = anthropic.Anthropic()
MESSAGE_BATCH_ID = "msgbatch_01HkcTjaV5uDC8jWR4ZsDV8d"

while True:
    message_batch = client.messages.batches.retrieve(MESSAGE_BATCH_ID)
    if message_batch.processing_status == "ended":
        break
    time.sleep(60)
```

Here `time.sleep(60)` spaces the checks one minute apart. The report code goes directly below the loop.